**The `/ip-legal:customize` skill**

Anthropic's claude-for-legal GitHub repository contains ip-legal, the IP Counsel plugin, which works from a practice profile written by a setup conversation called the cold-start interview. The plugin's `customize` skill, run as `/ip-legal:customize`, lets a user change one thing in that profile without re-running the whole interview and without hand-editing YAML. It is meant for requests such as "change my [thing]", "update my profile", "edit my config" or "customize". Its argument is either a section name or a description of the change.

The skill's instructions have Claude begin by reading two files:

```
~/.claude/plugins/config/claude-for-legal/ip-legal/CLAUDE.md
~/.claude/plugins/config/claude-for-legal/company-profile.md
```

The first is the plugin config, and the second is the shared company profile one level up. When the plugin config does not exist, or still contains `[PLACEHOLDER]` values, Claude is told to direct the user to `/ip-legal:cold-start-interview` first, since customize adjusts a profile that already exists.

With a working config, Claude is to show a map of the profile, grouped, with a one-line summary of each current value. The map has eleven groups: Company / who you are, IP practice profile, Risk posture, People, Portfolio, Brand protection, Enforcement posture, Clearance and FTO (freedom to operate), OSS review (open source), Workflow, and Integrations.

Next the skill has Claude ask what the user wants to adjust. For the chosen item, the steps run in a fixed order: show the current value, ask for the new value, explain what changes downstream, confirm, and write the change to the config. The closing message tells the user, "Done. Your next output will reflect the change."